**Getting repository files into a Cowork project**

To have Claude work with files from a repository inside a Cowork project, you select the repository, the branch and the files you want, and Claude Desktop saves copies of the text files in that selection on your computer. That route starts on the project's page: add files and choose **GitHub**. Two conditions apply: the organization runs Claude Desktop with its own model provider, and it has the GitHub connector set up. If the organization has also enabled the project coordinator, both the **GitHub** choice and the **Sync now** command are absent from projects.